**So here's my setup: users can quote an earlier cited passage, and I paste that text block, citations and all, into their next message to Claude. I'm moving to API version 2026-10-21. Will that still go through?**

It won't. Claude API version `2026-10-21` made the Messages API return a 400 error when a `user` message contains a `text` block whose `citations` array is non-empty. Your quoted passage fits that description once it lands in the user's turn.

The rule covers two placements: the `text` block sitting directly in the `user` message, and the `text` block nested inside a `search_result` block within that message. Wrapping the quote in a `search_result` therefore produces the same error.

To keep the quoting feature on `anthropic-version: 2026-10-21`, strip the entries from `citations` before you put the block in a `user` message.